**Levers on an eval's projected spend**

A cost lever is a change that lowers the projected price of an eval for a Claude-powered app once the estimate has come in too high. There are three. The judge, meaning the model that grades the app's outputs, can be switched to a cheaper model. Caching can be applied more aggressively. The input set can also be trimmed to the discriminating cases, which are the inputs that separate one variant of the app from another.